"A connected system that can't return holdings means ask and stop." That line marks the single case, among missing sources, in which Claude is not supposed to push ahead with whatever data is available. Other gaps, such as a relevant system that isn't connected, do not block the work. The rule appears in portfolio-rebalance-review, the portfolio review skill of Anthropic's Claude for Financial Advisors plugin.